**Q: How do I find out when my Claude Code org sign-in runs out? I'd also like my automated jobs to see the date.**

For a sign-in to an Enterprise Admin Console organization, run this in your terminal to see the end date:

```bash
claude auth status --text
```

Jobs that use the Agent SDK or JSON output can read the date from the `credential_expires_at` field, which is in any result message.

You don't have to wait for the sign-in to lapse before renewing it. Run the login command ahead of the end date and select your organization:

```bash
claude auth login
```

Renewing early matters for jobs, because one running under your sign-in can't start Claude Code after the sign-in ends.